# Operations note: recurring duties for an EFS applicant's account

When a customer applies directly to Anthropic for Enterprise Frontier Safeguards (EFS), some of the platform's work repeats for as long as the account uses EFS.

**Status checks while the application is open.** A scheduled task retrieves the customer's user profile with `GET /v1/user_profiles/{id}` and reads three feature statuses: `storage`, `cmek` and `human_review_exemption`. Two events have to happen before all three read `active`. Anthropic approves the customer, and the customer accepts the EFS terms in the Verification Portal. A declined application might not be visible in the response, so the platform asks the customer directly for news.

**Status checks after onboarding.** The same task keeps running, because the platform uses EFS for this customer only while the three features remain `active`. To end EFS for them, it moves their traffic.

**Routes for customers outside EFS.** The platform's routing covers two such groups. Requests for a customer who gets zero data retention (ZDR) instead of EFS go through the workspace for ZDR traffic. Requests for a customer who has neither EFS nor ZDR go through the workspace without EFS.

**Logging.** For every response that has a `msg_...` message ID, the platform writes down that ID together with the customer's user profile ID. If a Safety Case or an Access Transparency record later needs to be matched to a customer, this log can help with the trace.